**Do Skills go in the `tools` list of a Messages API request?**

*Question:* I figured the Excel skill is just another tool, so I was about to add it to `tools`. Is that where it belongs?

*Answer:* It belongs in `container`. In the Claude Cookbook notebook "Claude Skills for financial applications" (October 15, 2025), which uses the Anthropic Python SDK's beta call `client.beta.messages.create`, Skills are passed as `container={"skills": [...]}`. Each entry in that list is a dict with three keys: `type`, `skill_id` and `version`. The Excel skill looks like this:

```python
container={
    "skills": [
        {"type": "anthropic", "skill_id": "xlsx", "version": "latest"}
    ]
}
```

The `tools` parameter in that notebook holds something else, the code execution tool: `{"type": "code_execution_20250825", "name": "code_execution"}`. The request also sends the betas `code-execution-2025-08-25`, `files-api-2025-04-14` and `skills-2025-10-02`.